A 100-problem subset of SWE-bench Pro served as one of Anthropic's tests of output caps, the limits on tokens per turn. Claude Fable 5.1 ran once per cap at its default effort. It solved 94 of the 100 problems with a 16,384-token cap and 94 with a 64,000-token cap. On this workload the lower cap cost no solved problems.